Capacity planning for a wine-importer's research service assumes that the main agent will fan work out to many assistants once it is allowed to. Anthropic's measurements on the Claude API suggest checking that assumption first. Its team configuration gave a Claude Opus 5.5 lead agent at `medium` effort a tool to start helper agents of the same model, with no cap on their number. The lead rarely used it. In the baseline runs, without the time-matters sentence or the elapsed-time clock, it started a helper in 5 of 300 attempts on the DRACO deep-research benchmark, 13 of 1,479 on Humanity's Last Exam, and none of 280 on an internal physics set.

Anthropic's team results therefore mostly show the lead working alone, with the team's own instructions and tools. They say little about workloads where many helpers actually run.